A sales operations analyst has inherited a shared outreach account. He wants an overview of the identities and members on it, and he wonders whether preferences worked out with Claude can be kept.

The account is on La Growth Machine (LGM), a multichannel sales outreach platform. The La Growth Machine extension for Claude includes three identity and member tools, meaning named actions that Claude can call:

```
list_identities
save_identity_preference
list_members
```

As their names indicate, `list_identities` and `list_members` cover the overview he wants, and `save_identity_preference` saves a preference for an identity. La Growth Machine's listing also names saving AI-generated preferences among the things the extension lets Claude do. Setup needs no coding: he installs the extension, enters the LGM API key and starts asking Claude.